A hackathon is over, and its organizer wants the coding agent, built on self-hosted Claude Managed Agents, removed from the Kubernetes cluster. Needed files and keys are already saved, and any automated sync is permanently off.

Stop the dispatcher, which hands out sandbox pods, and delete the sandboxes. The last command is for GKE:

```bash
kubectl -n cma scale deployment/cma-dispatcher --replicas=0
kubectl -n cma delete sandboxwarmpools --all
kubectl -n cma delete sandboxclaims --all
kubectl -n cma delete sandboxes --all
```

Rerun the next command until no sandboxes, sandbox pods or volumes remain. Any `cma-egress` pods will still show at this stage.

```bash
kubectl -n cma get sandboxes,pods,pvc
```

Finish by uninstalling both Helm charts and deleting both namespaces, which removes everything left in them:

```bash
helm uninstall cma --namespace cma
helm uninstall cma-server --namespace cma-server
kubectl delete namespace cma cma-server
```